A smart report in Claude Enterprise is set up from three choices: a team, a date range, and the products to include. Smart reports describe what a team gets done with Claude and what it costs. Once the user has made those selections, Claude reads a sample of that team's transcripts and groups the work it finds into workstreams.